**Billing line items after the Claude Enterprise seat type migration**

Billing line items for a Claude Enterprise organization show the new seat type name, "Claude Enterprise", after the seat type migration. The names Standard and Premium are replaced because Anthropic is retiring those two seat types in favor of a single Claude Enterprise seat, with usage billed at API sticker price. After the seats flip, admins should go to Organization settings → Billing and confirm that the number of Claude Enterprise seats matches their expectations.